Basic fallback credit usage in the Python SDK needs one function for both calls and one check for a refusal. Fallback credit is the Claude Messages API beta that lowers the price of retrying on another model.

```python
client = anthropic.Anthropic()

def send(model, messages, token=None):
    return client.beta.messages.create(
        model=model,
        max_tokens=1024,
        cache_control={"type": "ephemeral"},
        messages=messages,
        fallback_credit_token=token or anthropic.omit,
        betas=["fallback-credit-2026-07-01"],
    )

response = send("claude-opus-5-5", messages)
details = response.stop_details
if details and details.type == "refusal":
    response = send("claude-opus-4-8", messages, details.fallback_credit_token)
```

The first call omits the token. The second passes it with unchanged `messages` and must happen within 5 minutes.